**Live and historical crypto market data in Claude**

Someone who wants both current and past digital asset market data while working in Claude can find an entry for that purpose in the Claude marketplace. Its tagline reads "Access Live & Historical Crypto Data, Indices", and its description credits institutional-grade infrastructure for powering the real-time and historical data. The entry is titled "CoinDesk", and the product's full name is the CoinDesk Data & Indices Connector.